Claude.ai, together with its associated mobile and desktop apps, is the primary way most people interact with Anthropic's assistant Claude. Users go there to ask questions, brainstorm ideas, and create and edit documents. Among the interfaces that offer Claude, Claude.ai is ideal for conversations, writing assistance, research, analysis and creating files.